Two teams at an engineering firm on Claude Enterprise each run a script against the Claude Plugins API. One fetches plugin versions in a tight loop, and the other sends validation requests. Each team planned as if it had the full allowance to itself.

The allowance is shared. Get Plugin Version (`GET /v1/organizations/plugins/{plugin_id}/versions/{version}`) is limited to 300 requests per minute, counted for the organization the key was created in. If the key has no organization of its own, the count belongs to the parent organization. All Plugins API `GET` and validation requests draw on that same 300. When both keys were created in the same organization, the two scripts have to keep their combined traffic within 300 requests per minute, for example 200 for one and 100 for the other.